**Adding a request hook to our self-hosted Agent Proxy under systemd. Anything to change in the unit besides the path?**

Possibly the stop timeout. Run `sudo systemctl edit agent-proxy` and add the hooks folder:

```
[Service]
Environment=SELF_HOSTED_AGENT_PROXY_HOOKS_DIR=/etc/agent-proxy/hooks
```

Next, add 15 seconds to the hook's timeout, which is how long one run of the hook may take. If the total is more than 30 seconds, raise `TimeoutStopSec` to that total. With `SELF_HOSTED_AGENT_PROXY_HOOK_TIMEOUT_SEC` at its default of 30, the total is 45 seconds, so the increase applies. Keep the restart, stop, and out-of-memory lines of the example unit when you make these additions.